**Comparing a mode-on request with a mode-off request**

Put two main-loop requests from Anthropic's orchestration mode example (Claude API, Python SDK, `claude-opus-5-6`) side by side, one sent with fan-out enabled and one after it was disabled. The system prompt, `output_config={"effort": EFFORT}`, `max_tokens=64000`, `tools=[WORKFLOW_TOOL, BASH_TOOL]` and `timeout=REQUEST_TIMEOUT_SECONDS` match. The mode is not an API parameter: its sole trace is the `role: "system"` notices inside `messages`, which supported models and platforms accept. The unsandboxed bash tool and the Workflow tool therefore remain offered in both states. Each request passes `system=SYSTEM_PROMPT`, is opened with `with client.messages.stream(...) as stream:`, and is collected through `stream.get_final_message()`.